The Claude for Manufacturing plugin records where each commercial rate came from. On the internal artifact, the origin appears next to the rate's value, written as the environment variable's name (such as `MFG_LABOR_RATE`), as *plant profile (confirmed)*, or as *plant profile (placeholder)*. The purpose is to let an estimator see which route priced the job.